**Q: I turned on the Design template for our org. That's the same switch as claude.ai/design, isn't it? And is that site sticking around?**

They are two different controls, and the site is closing. Standalone Claude Design at claude.ai/design shuts down on December 14, 2026. Until that date, Team and Enterprise admins manage it through its own setting in Organization settings > Claude Design. The Design artifact template is separate and lives under Templates in Organization settings > Artifacts.

Your users' existing projects remain at claude.ai/design until the closure. Up to 60 of those projects also show up in the Artifacts tab.